**Q: Someone in our team chat said the Cyber Verification Program works wherever EFS does. Accurate?**

Only in part. The Cyber Verification Program can be used with Enterprise Frontier Safeguards (EFS), Anthropic's beta Zero Data Retention (ZDR) offering for eligible organizations, but the combination is available on some platforms only. Having EFS on a given platform doesn't by itself mean the program is available there, so confirm that your platform is one of the supported ones before you plan around it.

Workspaces on Legacy ZDR follow a different rule. They need a data retention exemption that covers the program.